Agentic coding, as Anthropic describes it in "How to scale agentic coding across your engineering organization," shifts software development from writing every line to guiding implementation. The term covers tools such as Claude Code that understand broader context and handle multi-step tasks, unlike basic code completion. Anthropic adds that the organizations seeing good results focus on building foundations rather than rushing deployment.